# Troubleshooting: fields missing from MCP 2026-07-28 server messages

A Model Context Protocol (MCP) client built for protocol version 2026-07-28 will meet messages in which an expected value is absent. Three such cases are legitimate.

**A requested type is missing from the subscription acknowledgment.** The client asked for `promptsListChanged` in `subscriptions/listen`, but the `notifications/subscriptions/acknowledged` notification does not list it. The `notifications` field reports only the requested types that the server supports and agreed to honor, so a server with no prompts leaves `promptsListChanged` out. The field itself must be there: in `SubscriptionsAcknowledgedNotificationParams`, `notifications` (a `SubscriptionFilter`) is required, while `_meta` (a `NotificationMetaObject` inherited from `NotificationParams`) is optional.

**A result has no `resultType`.** This field of `Result` states the type of the result so that the client can determine how to parse the object. A server implementing 2026-07-28 MUST include it, so leaving it out is a bug in such a server. Servers on earlier protocol versions do not send it, and for backward compatibility the client MUST treat the absent field from those servers as `"complete"`.

**An input-required result has no `inputRequests`.** `InputRequiredResult` is the result a server sends when additional input is needed before a request can be completed. It can carry `requestState` alone, as in this load-shedding example:

```json
{
  "resultType": "input_required",
  "requestState": "eyJwcm9ncmVzcyI6IjUwJSIsInN0YXRlIjoicHJvY2Vzc2luZyJ9"
}
```

A parser that demands `inputRequests` would wrongly reject this message. The invalid case is a result in which both `inputRequests` and `requestState` are missing.